**Q: Study Duration ends at the last participant's final visit, doesn't it? I'm filling in the NIH/FDA protocol template's Synopsis.**

No, it runs until data analyses are complete. The NIH/FDA clinical trial protocol template, included with Anthropic's clinical-trial-protocol skill, defines Study Duration as the estimated time, in months, from when the study opens to enrollment until completion of data analyses. Visits are the measure for a separate field, Participant Duration, which is the time it will take each individual participant to complete all participant visits. The template offers months as an example unit for that field. The two entries are the last rows of the Synopsis table in Section 1.1, with Study Duration listed first.